**Q: Compliance and legacy systems: what's the argument in Anthropic's Code Modernization Playbook?**

The argument is about a mismatch in pace. Anthropic's Code Modernization Playbook says compliance requirements continue to evolve while legacy systems remain static. The result, according to the playbook, is an ever-widening gap between what regulations demand and what the systems can deliver. It raises the point while discussing rising technical debt and security risks, and it describes organizations as trapped between the fear of change and the escalating risk of maintaining the status quo in an environment of increasing cyber threats and regulatory scrutiny.